**Spot the bug in my result payload**

*Claude Managed Agents, Python SDK. My test-runner tool finished and I built this reply. Is it right?*

```python
{"type": "user.custom_tool_result", "content": "All 42 tests passed."}
```

Two things are off: the ID of the call is missing, and `content` has to be a list of blocks. A `user.custom_tool_result` event has three fields. `type` is the string `"user.custom_tool_result"`. `custom_tool_use_id` is the ID of the `agent.custom_tool_use` event that requested the tool, which is `event.id` in a streaming loop and looks like `"sevt_abc123"`. `content` holds blocks such as a text block. The corrected event is:

```python
{
    "type": "user.custom_tool_result",
    "custom_tool_use_id": "sevt_abc123",
    "content": [{"type": "text", "text": "All 42 tests passed."}],
}
```

Put that dictionary in the `events` list of `client.beta.sessions.events.send`.